**Troubleshooting: "I can't buy a Claude gift subscription"**

**Symptom.** You want to give someone a Claude plan as a present, but you can't find a way to purchase a gift subscription.

**Cause.** Claude gift subscriptions are currently unavailable to purchase. Nobody can buy one at this time, and Anthropic has no date to share yet for when purchasing will be available again.

**Is my account the problem?** No. The unavailability applies to all accounts, so there is nothing to fix on your end. A friend or colleague trying from a different account faces the same restriction, because it is not tied to any particular user.

**What about a gift I bought earlier?** Gift subscriptions purchased while they were still available are a separate matter, and two points apply to them:

- Such a gift includes full access to all features of the plan that was selected at purchase. The recipient gets that plan's complete feature set.
- A previously purchased gift expires 365 days after the purchase date. The count starts on the day the gift was bought, so look up that date if you want to tell the recipient how much time remains.

**Resolution.** For a new gift, no workaround in your account will help, and no return date has been announced. For a gift you already paid for, work out the expiry date by adding 365 days to the purchase date and pass it on to the recipient.